**Making a pre-send token estimate cover earlier reasoning**

An estimate of conversation size should include the thinking blocks from previous turns, yet it can miss them when the counting call is attributed differently from the conversation. One way this happens on the Claude API: Messages requests carry a customer's `passthrough` ID while the helper that counts tokens sends none. That is a switch to no ID, and earlier thinking blocks can fall out of the total. Sending a different ID risks the same gap. Attach the same user profile ID to token counting requests too.